# Troubleshooting: null fields and HTTP 410 in the per-user token usage report

These entries apply to Get Per-User Token Usage (`GET /v1/organizations/analytics/user_usage_report`), a legacy Claude API report for organizations on a Claude Enterprise plan.

**`model`, `product` or `speed` is null in every row.**
The dimension fields `model`, `product`, `context_window`, `inference_geo`, `speed` and `rbac_group_id` stay null until the request lists them in `group_by[]`. After grouping, they hold values such as `claude-opus-5-5`, `chat`, `0-200k`, `global`, `fast` and `rbac_group_012rppKaSVsmTo6NqRDXQXNF`. Some nulls can remain on grouped rows. Code execution, for example, has no specific model and no context-window tier.

**The Slack fields are empty.**
Usage of Claude Tag (Claude in Slack) is described by `claude_tag_category` (for example `dm`), `claude_tag_user_id` and `slack_channel_id` (for example `C0123ABCDEF`). Each one is filled only when it appears in `group_by[]`.

**`claude_tag_user_id` matches no claude.ai account ID.**
The value is a Slack user ID such as `U0123ABCDEF`, not a claude.ai user ID. It also cannot be combined with `group_by[]=rbac_group_id` or the `rbac_group_ids[]` filter.

**A row's `starting_at` and `ending_at` are null.**
These RFC 3339 timestamps describe the row's UTC time bucket, so they exist only when the request sets `bucket_width` (`1d`, `1h` or `1m`). Setting it makes the `ending_at` request parameter required.

**A later page returns HTTP 410.**
The cursor has expired, which can happen after the underlying data refreshes. Start again from the first page. While `has_more` is true, send the `next_page` value as the `page` parameter and leave every other parameter as it was.